# How to read a Workspace's inference data privacy settings with Terraform

The `anthropic_beta_workspace` data source in the Anthropic Terraform provider (`anthropics/anthropic`, in public beta) has a read-only attribute, `inference_data_privacy`. It shows where a Workspace's retained inference data and transcript copies go, and whether Anthropic's human review applies.

**Step 1. Turn on the beta.** Terraform reads `inference_data_privacy` only if `efs-2026-10-01` is in `betas`, the list of values sent in the `anthropic-beta` header.

```hcl
variable "workspace_id" {
  type = string
}

data "anthropic_beta_workspace" "this" {
  workspace_id = var.workspace_id
  betas        = ["efs-2026-10-01"]
}

output "privacy" {
  value = data.anthropic_beta_workspace.this.inference_data_privacy
}
```

**Step 2. Find the three nested attributes.** They are `human_review`, `safeguards_storage` and `transcripts_storage`. The attribute includes `safeguards_storage` even when the organization doesn't have External Storage enabled, while each of the other two has a value only if its feature is enabled.

**Step 3. Check `human_review`.** Its `type` string is either "disabled" or "enabled". A value of `disabled` is one of two conditions: human review is off only while the setting is `disabled` and Anthropic's approval stands.

**Step 4. Check `safeguards_storage`.** This tells you the destination of the data that Anthropic's safeguards systems retain for the Workspace, expressed through the nested options `external`, `internal` and `none`.

**Step 5. Check `transcripts_storage`.** This tells you where copies of the Workspace's transcripts and cases are sent. Cases are Anthropic's safety findings about those transcripts. It has the same three nested attributes: `external`, `internal` and `none`.

For both storage attributes, a recent change may not have taken effect yet when you read the value.